Two different customers can return from Linked billing approval (Claude API, beta) with the same result. The first clicked **Cancel**, so no connection was made. The second was offered no organization, because they hold neither the Admin nor the Billing role in any Claude organization that's eligible to link, and they went back to the app. In both cases the developer's app receives `access_denied`, an error that other causes can produce too.